**A Console change that accompanies the chart 1.x upgrade**

Upgrading a Claude Platform MCP tunnel (research preview) from a 1.x release of the Anthropic Helm chart involves more than editing `values.yaml`. One change happens in the Claude Console, on the Workload Identity Federation rule that lets the chart's setup component authenticate to the Tunnels API. The rule's scope moves from the organization-level name to the workspace-level one: replace `org:manage_tunnels` with `workspace:manage_tunnels`.